When judging whether Claude Haiku 4.5 is likely to know a topic well, the earlier of its two dates is the one to check. What the model knows is most extensive and reliable through February 2025, even though its training data reaches a later month. The July 2025 date is called the training data cutoff, and the February 2025 date is called the reliable knowledge cutoff.